Six components are included when the AgentMail plugin is added from the Claude marketplace. Work with the SDK belongs to `agentmail`, shell commands to `agentmail-cli`, the hosted MCP server to `agentmail-mcp`, and agent frameworks to `agentmail-toolkit`. The remaining two are `agentid`, for creating accounts at third-party services, and `agent-email-patterns`, for the architecture of agents that communicate over email. AgentMail itself is the plugin that provides an agent with an email address of its own.